**Budget review wants evidence, and I have anecdotes**

*Developers tell me they love Claude Code, but the committee deciding next year's tooling budget wants numbers. Anything official I can pull?*

The Claude Code Analytics API serves two purposes that fit. Adoption monitoring identifies which teams and users get the most value from Claude Code. ROI justification supplies concrete metrics to justify Claude Code internally and expand its use.

Daily records report sessions, lines added and removed, commits, pull requests, accepted and rejected tool proposals, and estimated cost per model for each user or API key. Setting output figures beside cost gives the committee something measurable.

You need Admin API credentials, such as a Console Admin API key; keys scoped to a single workspace don't work. Usage from Claude subscription sign-ins isn't included.